Two hundred lines of a bike-rental assistant's Go code do nothing but plumbing: piece together Claude's reply from fragments, spot a request to check dock availability, call the function, send the result back and start again. Riders still need to see the answer as it is written.

The Claude API Go SDK has a streaming tool runner, in beta, for streaming with tools, which are functions that Claude can call. The runner builds each message and runs that message's tool calls automatically, the two jobs the plumbing was doing.

```go
runner := client.Beta.Messages.NewToolRunnerStreaming(tools, anthropic.BetaToolRunnerParams{BetaMessageNewParams: params, MaxIterations: 5})
for events, err := range runner.AllStreaming(ctx) {
    if err != nil { log.Fatal(err) }
    for event, err := range events {
        if err != nil { log.Fatal(err) }
        fmt.Print(event.Delta.Text)
    }
}
```

The `tools` value is a `[]anthropic.BetaTool` and `params` is a `BetaMessageNewParams`. Tool handlers should check their own input, since the runner doesn't validate it against the schema.